**Scheduled exports in the build-connector skill**

The build-connector skill, one of the skills in Anthropic's Small Business plugin, includes a rule for data that arrives through scheduled exports. Claude is told to check the age of the exported file and, if the file is older than the expected interval, to say so. The rule appears under the skill's gotcha on silent failure, its term for a connector that stops working without any notice to the owner.